# Glossary: the paid latency levers on the Claude API

**Lever.** A change to a Claude API application that may shorten the wait for a completed task. Some levers add to the bill, and those are called paid levers.

**Fast mode.** A paid lever. Before anyone measures or adopts it, the amount it would add per task is placed next to what a task costs today.

**Pre-warming, a longer cache duration, keep-alives.** Three levers related to caching. All three can cut latency, and all three add cost.

**Hedged requests and concurrent subagents.** Two more paid levers. Using either raises what a task costs.

**A larger model or a higher effort level.** Moving up in model size or in effort costs money, which puts both moves in the same group as fast mode, pre-warming and hedged requests.

**Cost limit.** The ceiling on total cost per task. When the application's owner has set none, the default is *no extra cost*: the total per task stays at or below today's. The limit covers the total and not each change, so a paid lever can be tried under it when it is paired with savings, such as a smaller model or fewer output tokens, that could bring the total back to today's cost or lower. The pairing counts only if its measured total stays within the limit and quality holds.

**"Above your cost limit."** The label for a paid lever that does not fit. Such a lever stays in the list of options with its price, so the owner can see what a higher limit would buy. If the limit is the default and not one the owner chose, the label says so.